The append-only rule applies to both Claude Opus 5.6 and Claude Sonnet 5.6: new content goes at the end of the conversation, and earlier turns stay as they were. Switching a conversation between models doesn't suspend it. A prefix check enforces the rule by confirming that the `system` prompt, `tools`, and messages before a returned thinking block haven't changed. When a product such as the Claude Agent SDK manages the history, find out whether that check affects the app.